# Questions and answers: the terminal bell in Claude Code's screen reader mode

Screen reader mode, available in Claude Code CLI version 2.1.181 and later, uses sound to signal when Claude needs attention.

**What is the terminal bell?**
It is the alert sound of the terminal application in which Claude Code is running.

**When does it play?**
Three events trigger it in screen reader mode:

1. Claude finishes a reply.
2. A permission prompt appears.
3. A long-running tool finishes.

**Why is there no sound on my machine?**
Look at the bell setting in the terminal application. Some terminals leave the alert sound off by default.

**Does Claude Code have a notification setting of its own?**
Yes. Claude Code's notification channel is set with the `/config` command, under notifications:

```
/config
```

**What if something still doesn't work with my terminal or screen reader?**
Report it by opening an issue at https://github.com/anthropics/claude-code/issues, the Claude Code GitHub repository. Put the screen reader in the title of the issue, and include these details in the report:

- operating system
- terminal application
- screen reader name
- screen reader version

The same reporting route applies to any problem between Claude Code and a screen reader or terminal, whether or not it involves sound.